Every feature in a white-label menu-design product gets a maturity label per hosting option, because resellers pick where their Claude calls run. The developer is filling in the row for the agent's whole-job token allowance and wonders whether any option has it out of beta.

None does. Task budgets, which give a supported model such as `claude-opus-5-6` an advisory token budget and a running countdown for a full agentic loop, have beta status on all five platforms that support them:

- Claude API
- Microsoft Foundry
- Claude Platform on AWS
- Claude Models on Google Cloud (Google managed)
- Claude Models on Google Cloud (Anthropic managed)

The row therefore reads "beta" in each column. The feature's beta header is `task-budgets-2026-03-13`, and the budget itself is the `task_budget` object inside `output_config`.